A risk analyst at a small fund, Tunde, is asked whether one Claude add-on can cover both plain crypto prices and the derivatives his desk watches. He needs to know what kinds of data it reaches before recommending it.

The CoinDesk Data & Indices Connector is a candidate. According to its Claude marketplace listing, it gives access to regulated indices, benchmarks, spot prices, futures and options data across leading exchanges. The listing also names four specific kinds of data within that coverage: funding rates, open interest, orderbook depth and trade history.

Tunde can compare his desk's checklist against those categories. Spot prices cover the immediate market, while futures and options cover derivatives. The words "regulated" and "leading" come from the listing itself. If the coverage matches, he uses Add to Claude on the CoinDesk marketplace page.